Gabriel has written a function for looking up stock in his bike shop and wants Claude to use it. He starts sketching keyword matching that would trigger the function whenever someone types "inventory", and he labels the function "helper 1".

On an MCP server, the function becomes a tool, which is a function that the server offers to Claude. Claude decides when to call it by reading the tool's `description`, so that text is where Gabriel's effort belongs. In the MCP TypeScript SDK the field is part of the object passed to `registerTool`. Anthropic's quickstart "Build your first MCP server for Claude" gives its `roll_dice` tool this one:

```js
description: 'Roll `count` dice with `sides` sides each. Returns each roll and the total.',
```

It says what the tool does, names the inputs and states what comes back. Gabriel writes a similar sentence about his stock lookup.